# Leaving things unsaid in an Agent Skill, and verifying the result

Some of the best instructions in an Agent Skill, the `SKILL.md` guidance Claude reads for a task, are short because they rely on the model. Two kinds of omission are common.

The first drops background knowledge. For PDF text extraction, about 50 tokens suffice: the line "Use pdfplumber for text extraction" plus this Python code.

```python
import pdfplumber

with pdfplumber.open("file.pdf") as pdf:
    text = pdf.pages[0].extract_text()
```

A version three times as long, covering what PDFs are, why a library is needed and installation with pip, is worse, since Claude can be assumed to know about PDFs and libraries.

The second drops the method. High-freedom instructions are text-based and belong where multiple approaches are valid, decisions hinge on context and heuristics steer the work. A code review section may only list its steps: analyze the structure, look for bugs or edge cases, suggest readability and maintainability improvements, and verify project conventions. Such a task resembles an open field with no hazards, where a robot needs only a general direction. The approach does not extend to a narrow bridge between cliffs, such as database migrations with an exact sequence, where exact instructions and guardrails (low freedom) are required.

Skills act as additions to models, which means their effectiveness depends on the underlying model. Test on every model you plan to use. With the fast, economical Claude Haiku, ask whether the guidance is sufficient. On the balanced Claude Sonnet, look for clarity and efficiency. For Claude Opus, with its powerful reasoning, check that nothing is over-explained. Text that is ideal for Claude Opus might need added detail for Claude Haiku, so a multi-model Skill should aim for instructions that serve all of its models well.